Results such as "faster," "smaller" or "cheaper" do not settle novelty, since they are unexpected in some cases and obvious in others. What counts in an invention's favor at the first screen is a combination whose result goes beyond the additive, a new mechanism as opposed to a new application, or a solution to a problem the field had left unsolved, backed by an account of why earlier approaches failed. Anthropic's invention-intake skill, in the ip-legal plugin of the claude-for-legal repository, treats these three as its novelty green flags.